# The k12-teacher-skills Repository: An Overview

Claude for Teachers comes with a set of agent skills for classroom work, and their source code is kept on GitHub in the repository anthropics/k12-teacher-skills, titled "Agent Skills for K-12 Teachers." Alongside the skills, the repository contains the evaluation framework for them.

## The four skills

Each skill is identified by a name that begins with `k12-`:

- `k12-lesson-plan-creation`
- `k12-lesson-differentiation`
- `k12-lesson-prep`
- `k12-check-for-understanding`

Three of the names concern lessons: creating a plan, differentiating a lesson and preparing to teach one. The fourth concerns checking whether students have understood.

## Who developed the materials

Some of the content was produced jointly by Anthropic and Learning Commons. The README limits this credit with the words "where noted," so it applies to the materials marked as co-developed and not automatically to every file. The two organizations collaborated with a stated aim: to help Claude create classroom materials that are grounded in academic standards and that follow best practices from learning science research.

## How the files are arranged

Two directories match the repository's two purposes. The `plugin/` directory carries the main skill content, packaged as a plugin. It also includes third-party MCP servers aimed at teachers, which are available for users to enable. The `evals/` directory carries the evaluation framework, together with guidance on adapting it to a different use case. A reader who wants to see how a skill is written looks in `plugin/`, and a reader who wants to evaluate skills starts in `evals/`.